Suppose a new agent scenario (a breakout) in Anthropic's agent-sdk-workshop repository tests whether the agent notices that an account looks healthy although its sponsor has left. While tailoring the mock data, the author must put the sponsor's exit somewhere the agent can discover it, namely in the interaction history. The same rule applies to any judgment test: the evidence belongs in the mock data, which is what encoding the edge case means.